# Worked example: re-measuring a prompt after a tokenizer change

A tokenizer splits text into the tokens that the Claude API counts for billing and for context limits. When the tokenizer changes, identical text gets a different count.

**Starting point.** A code analysis tool sends a repository snapshot that measured 200,000 tokens on Claude Sonnet 4.6.

**Step 1: Claude Sonnet 5.** This earlier Sonnet introduced a new tokenizer that yields about 30% more tokens than Claude Sonnet 4.6 for the same text. The snapshot becomes roughly 200,000 × 1.3 = 260,000 tokens, well inside the 1M context window. At $2 per million input tokens, one uncached request costs about $0.52 in input. The model offers near-Opus quality on coding and agentic work, high-resolution vision at 2576px and 128K max output.

**Step 2: Claude Sonnet 5.5.** The previous Sonnet is still served and uses the same tokenizer as Claude Sonnet 5, so the estimate of 260,000 tokens carries over. Prices stay at $2 input and $10 output per million tokens, and the one price difference is cache reads at $0.10. Reading the whole snapshot from cache costs about 0.26 × $0.10 = $0.026. Context remains 1M and max output 128K. Adaptive thinking is on by default, and effort defaults to `high`, with levels that were recalibrated.

**Step 3: Claude Sonnet 5.6.** The current Sonnet keeps the Sonnet 5.5 rates ($2, $10 and $0.10 for cache reads), the 1M context and the 128K max output. Its thinking behavior differs, so output volume needs a fresh measurement. Default effort drops from `high` to `medium`, and thinking cannot be turned off: `thinking: {type: "between_tools"}` returns a 400 on Claude Sonnet 5.6.